With `showClearContextOnPlanAccept` set to `true`, Claude Code adds an option beginning **Yes, clear context and …** to the menu that appears when Claude finishes a plan in plan mode. The ellipsis stands for text that Claude Code fills in. That remaining part of the label names the permission mode the session will continue in, and it shows how much of your context the planning used. When the setting is `false`, which is the default, the plan approval menu contains no clear-context option.

```json
{
  "showClearContextOnPlanAccept": true
}
```